Sending a question to Claude Haiku 5.5 with one optional tool took six arguments in the Claude Cookbook "Tool choice" notebook of May 15, 2024: `system`, `model`, `messages`, `max_tokens`, `tool_choice` and `tools`. The token limit was 2048, and the `auto` type left the tool call up to the model. All six go to `client.messages.create` in the Anthropic Python SDK, shown here with an abbreviated system prompt and a mock tool:

```python
from anthropic import Anthropic

client = Anthropic()

system_prompt = "Answer as many questions as you can using your existing knowledge."
messages = [{"role": "user", "content": "Who won the most recent Miami Grand Prix?"}]
web_search_tool = {
    "name": "web_search",
    "description": "A tool to retrieve up to date information on a given topic by searching the web",
    "input_schema": {
        "type": "object",
        "properties": {
            "topic": {"type": "string", "description": "The topic to search the web for"},
        },
        "required": ["topic"],
    },
}

response = client.messages.create(
    system=system_prompt,
    model="claude-haiku-5-5",
    messages=messages,
    max_tokens=2048,
    tool_choice={"type": "auto"},
    tools=[web_search_tool],
)
```